After registering his board-game meetup site so that players can use their Claude accounts, a developer posts the link in a group chat. He wonders whether all forty players can log in tonight.

Not yet, unless they are test users. With signing in with Claude, which is in beta, a new app starts in testing, and in that state only its test users can sign in. Opening it to other Claude users takes two things: the developer publishes the app, and Anthropic reviews it. For tonight, the Claude option works for the app's test users, and the other players need a different way in. His next step is to publish the app for review, and to hold the wider announcement until that review is done.